Noor, a technical writer, made a small personal plugin and is tired of pointing Claude Code at its folder on every launch. She has no interest in running a plugin catalog for one person.

She can save the plugin directory under `~/.claude/skills/`. The project's `.claude/skills/` is the other accepted location. The directory must contain `.claude-plugin/plugin.json`, and Claude Code then gives the plugin an id ending in `@skills-dir`.

Whether the plugin is on follows `defaultEnabled` in its manifest. A settings file overrides that in either direction by setting `"<name>@skills-dir"` to `true` or `false`, with `<name>` taken from the manifest's `name`. For a plugin named `style-guide`, Noor could force it on:

```json
{
  "enabledPlugins": {
    "style-guide@skills-dir": true
  }
}
```

Managed settings can block skills-directory plugins without showing an error, which is worth checking if hers doesn't load.